**Access request and approver's reply: an operations tool on Claude Platform on AWS**

*Request.* Our on-call tool for Claude Managed Agents on Claude Platform on AWS must do four things: follow a live session and post events into it, archive session threads, show how much work an environment has, and redact memory versions. We ask for these AWS IAM actions (prefix `aws-external-anthropic`): `GetSession`, `ArchiveSession`, `ProcessEnvironmentWork`, `DeleteMemoryStore`.

*Reply.* Only the first is approved as written.

1. **Following and posting.** `GetSession` lets the tool list events and open `GET /v1/sessions/{id}/events/stream`. Posting to `POST /v1/sessions/{id}/events` needs `UpdateSession`, which was missing and has been added.
2. **Threads.** `POST /v1/sessions/{id}/threads/{id}/archive` is authorized by `UpdateSession`, so `ArchiveSession` is removed. Listing threads and reading a thread, its events or its stream all work under `GetSession`.
3. **Environment work.** Viewing uses `GET /v1/environments/{id}/work`, `/work/{work_id}` and `/work/stats`, all under `GetEnvironment`. `ProcessEnvironmentWork` is for `GET /v1/environments/{id}/work/poll` (a GET, yet not covered by `GetEnvironment`) and for `POST /v1/environments/{id}/work/{work_id}` with its `/ack`, `/heartbeat` and `/stop` routes. The tool calls none of those.
4. **Redaction.** `POST /v1/memory_stores/{id}/memory_versions/{id}/redact` requires `UpdateMemoryStore`. Note that the same grant permits creating, updating and deleting individual memories. `DeleteMemoryStore` authorizes nothing but `DELETE /v1/memory_stores/{id}`. Finding the version to redact means listing memory versions, which takes `GetMemoryStore` rather than `ListMemoryStores`.

Granted:

```text
aws-external-anthropic:GetSession
aws-external-anthropic:UpdateSession
aws-external-anthropic:GetEnvironment
aws-external-anthropic:GetMemoryStore
aws-external-anthropic:UpdateMemoryStore
```